**Q: "Workflow run" in Claude Managed Agents: what is it, in plain terms? And is it a black box?**

Start with the workflow. It is a program that the agent writes, and it runs many agents in phases and combines their results. The server executes that program in the background, and the execution is one workflow run.

The agents in it come from one of two places: the workflow defines them itself, or it picks them from a list that you give.

A run is visible to you. You follow it by its phases, and you can read each of its threads. Dynamic workflows are part of multiagent orchestration, which is in beta. They are enabled by default under the `multiagent_20261001` type, which is not available on Amazon Bedrock.